**Q: As a reviewer I need to tie figures back to the CIM. Which statements does datapack-builder extract, and does it keep track of where they came from?**

It does keep track. In Step 1.2 of its workflow, the datapack-builder skill in Anthropic's Investment Banking plugin tells Claude to note all page references for traceability, so a figure taken from a CIM (Confidential Information Memorandum) or similar document can be followed back to its page. The step extracts historical income statement data, the cash flow statement and balance sheet snapshots, which may be year-end or quarter-end. Management projections are extracted too, if they are available. This supports the skill's accuracy standard that every number be traced to its document with a page reference.